**Two questions to ask when earlier reasoning goes missing**

If a resumed conversation seems to have lost the reasoning that Claude Sonnet 5.6 did earlier, check two things. Did the conversation move to a different model? Among other models, only Claude Opus 5.6 can pick that reasoning up. Was the request sent from a different account? One that neither produced the reasoning nor is linked to the producing account can't use it. In both cases the API drops Claude Sonnet 5.6's thinking blocks. To avoid the account case, send each saved conversation through the account where it began.